**Q: Retries are harmless, right? Our HTTP layer resends a Claude API call on timeout, and I can't see why adding a message thread would affect that.**

With a message thread, that assumption doesn't hold. A thread lets each call after a conversation's first send only its new messages, and it clashes with any technique that sends one call twice. A client retry like yours is one example. A hedged request, where a duplicate goes out in case the first is slow, is another.

Treat the retry as one item in a wider review. Take every latency technique your application uses and check each against two things: the thread's rules about which request fields it holds fixed, and the features that threads don't support.